**Q: Looking at the skills that `anthropic_skills` returns, how can I tell which ones we wrote, which came from Anthropic, and which came from somewhere else?**

Check the `source` attribute on each entry in `items`. In the Anthropic Terraform provider's `anthropic_skills` data source, an item's `source` is a nested object, and its read-only `type` string says where the Skill comes from. There are four possible values:

- `"custom"`: authored by the platform user and private to their workspace.
- `"anthropic"`: published by Anthropic, shared and read-only.
- `"anthropic_example"`: an Anthropic-published sample Skill.
- `"plugin"`: resolved from an installed plugin.

This nested object is different from the data source's top-level `source` argument, which is an optional String that you set to filter the results.